One hostname does two jobs at a small software company: `auth.example.com` hands out tokens and also serves the customer API. The founder wants Claude to call that API from Slack, so the host that issues tokens is also the host Claude needs to reach.

Claude Tag's federated agent access allows this under two conditions. In an authorization server connection, **Allowed API hosts** can include the token endpoint's host only when:

1. The endpoint's address has a folder of its own, like `/oauth2` in `https://auth.example.com/oauth2/token`.
2. **Allowed API paths** are listed for the connection.

If the founder's endpoint is `https://auth.example.com/token`, it has no folder of its own, and she has to move it under one first. She can then add the host and list API paths such as `/api/customers`, which must not overlap the token endpoint's folder.